**Q: First time building with Managed Agents, and we're on Claude Platform on AWS. I need to hand the agent a new rule while a session is already running. Which models can I pick?**

Ten models support this feature, called mid-conversation system messages, in Managed Agents on Claude Platform on AWS: Claude Fable 5.2, Claude Fable 5.1, Claude Fable 5, Claude Opus 5.6, Claude Opus 5.5, Claude Opus 5, Claude Opus 4.8, Claude Sonnet 5.6, Claude Sonnet 5.5 and Claude Haiku 5.5. To deliver the rule, send a `system.message` event. It applies to that turn and every later one, while the agent's own `system` field cannot change during a session. The Messages API on this platform supports the identical ten models, using a `role: "system"` entry in `messages`.